Lena routes Claude Desktop traffic through her company's gateway. She never configured tool search, yet after a December 2026 update she finds it switched on.

The cause is the managed configuration key `toolSearchEnabled`, which her configuration leaves unset. Claude Desktop v18.57950.1 (2026-12-08), an entry that also covers 18.57950.0, turned tool search on for most gateways when that key is unset. Leaving the key out therefore no longer means that tool search is off.

If Lena wants tool search, she changes nothing. If she wants to keep it off until she has tested it against her gateway, she sets `toolSearchEnabled` to `false`. From v19.28495.1 (2026-12-15), `false` also left out the beta value `per-turn-control-2026-07-01`.